PostHog and Pydantic Logfire are partner platforms to which the Claude API and the Anthropic SDK can send OpenTelemetry traces. PostHog is an all-in-one platform for building products. Pydantic Logfire provides production-grade AI and general observability. Both accept the OpenTelemetry Protocol (OTLP), and the traces they receive are full records of individual requests through a system.